Before adapting Anthropic's sample Security posture attestation rules, check that your SIEM (security information and event management) system keeps these Compliance API Activity Feed fields: `status`, `action`, `actor.type`, `actor.user_id`, `organization_uuid`, `id` and `created_at`. The five rules filter, group and count on them. You also need `type`, because each rule narrows the feed to a single kind of activity:

```sql
type == "org_security_control_attestation_updated"
```